A computational chemist sees a row giving the largest positive area in square ångströms and assumes it describes one contiguous patch she could outline on the model. In the Binder Gauntlet back-tests (`binder-gauntlet/backtests.md`, anthropics/life-sciences), the quantity is called a "surface region", and it is not a clustered patch.

It is computed residue by residue. For each exposed residue of a class, such as the positive residues K and R, the accessible surface of all exposed residues of that class whose Cβ lies within 10 Å of it is summed. The reported value is the maximum of these sums over residues. "Exposed" means relative accessibility ≥ 0.20 in the binder alone. The page describes the measure as a residue-level analogue of the spatial-aggregation-propensity neighbourhood sum. It is used for positive, negative and hydrophobic residues.